The Claude for commerce merchant agent proposes writes as staged changes, which apply only after a person approves them outside the conversation. The mechanism depends on the runtime. On the Messages API path it is a button in the merchant portal, on the Claude Agent SDK it is a confirmation prompt in the console, and on Claude Managed Agents it is an always-ask permission policy on the apply tool. An approval typed in chat approves nothing.